An engineering director, Henrik, is weighing whether to rewrite a heavily used service in a different programming language. Before he proposes AI assistance for the job, he wants a real case in which engineers guided a model through a rewrite of something central.

Anthropic has published one about Claude's own infrastructure, titled "Migrating the Messages API from Python to Rust." The service that handles every Claude Messages API request was migrated from the Python programming language to Rust. The engineers behind the migration are Arvin Aminpour and Bharat Mediratta, and in the piece they discuss how they directed Claude through this large-scale Rust rewrite. The case fits Henrik's question on two points: the service is one that every Messages API request depends on, and human engineers directed Claude's work.